**Per-run pause indicators for dynamic workflows?**

*Session-level status is too coarse for me. With several dynamic workflow runs open in one Claude Managed Agents session, what tells me that the budget stopped a run, and that it started again?*

Each run that the budget pauses gets its own pair of events. `workflow_run.status_idle` arrives when the run is paused at the cap, and `workflow_run.status_running` arrives when it resumes. Resumption follows an accepted update to the session's budget, meaning a value above the consumed list cost or `"budget": null`. A paused run hasn't ended, and sending `user.interrupt` at the cap ends no run. For the session-wide signal, watch `session.status_idle` with `stop_reason: budget_reached`.